**Defining the bash tool on Claude Platform**

"Bash tool" is the name of a Claude API client tool, currently versioned `bash_20250124`. A client tool is one whose work happens in the developer's application. Claude's part is limited to asking: it names a shell command in a `tool_use` block. The application executes that command in a persistent bash session, meaning a shell that stays open between commands, and passes the output back as a tool result in a `tool_result` block. At no point does Claude run the command.